TLS for an MCP tunnel (research preview, Claude Platform) runs inside a WebSocket stream: the proxy's listener is plain WebSocket, and the inner TLS within it uses a server certificate. Without programmatic access, the operator generates that certificate, and its SAN has to contain the wildcard `*.<tunnel-domain>`. Three lines give it the right extensions: `subjectAltName = DNS:${TUNNEL_DOMAIN},DNS:*.${TUNNEL_DOMAIN}`, `authorityKeyIdentifier = keyid,issuer` and `extendedKeyUsage = serverAuth`. They are written to the extension file `data/tls.ext`.